**Q: I came across something called "Website Redesign & Landing Page Design" on claude.com. What is it?**

It is a plugin listed in the Claude marketplace on claude.com, at claude.com/marketplace/plugins/website-redesign-landing-page-design. Its job is website redesign and landing page design, and its starting point is a link: you give Claude the address of a web page, and the design work begins from that page. The listing sums this up as "Website redesign and landing page design from a link." The result, as the listing describes it, is a new version of the page delivered as finished HTML. An "Add to Claude" button appears on the listing page.